Before his old data arrived, Jun, a communications specialist, created a project called Newsletter on his new computer. His old computer has a project with that name too, with carefully written instructions and files.

After he imports the export zip file in Claude Desktop for Claude for Government, the **Duplicates** step lists any project he created himself on this computer that shares a name with one in the zip file. **Keep separate** keeps the imported project whole, so that is the button for Jun.

**Merge into existing** in this step moves the imported project's chats and memory into his new project, leaves the files in a folder outside that project, and drops the imported instructions if his project has its own. It behaves differently from the same-named button in the dialog for projects that the Claude for Government Web import brought.